**Which Claude model returns embeddings, and does my Anthropic API key cover it?**

No Claude model does this, because Anthropic doesn't offer its own embedding model. Embeddings, the numerical vectors that let you measure semantic similarity between texts, come from a separate provider. Voyage AI by MongoDB is one such provider, and it's worth assessing several vendors for your use case.

The credential for Voyage AI is a model API key, which you create in MongoDB Atlas:

1. Sign up for a MongoDB Atlas account, or log in to an existing one.
2. Open your Atlas project and select **AI Model APIs** in the navigation bar.
3. Click **Create model API key**.
4. Give the key a name and click **Create**.

Exporting the result as `VOYAGE_API_KEY` is a convenient next step.